Owen is a staff engineer with no spending ceiling at his company. He is still curious about what his heavy Claude Code use costs, and he has been keeping rough tallies in a notes app.

His requests go through a Claude apps gateway, which can report the estimate to him even though no cap applies. The gateway must have an `admin:` block in `gateway.yaml`, the block that enables its admin API and spend limits. Both Owen's machine and the gateway server must run v2.1.319 or later. When those conditions hold, `/usage` in Claude Code lists his estimated spend under **Spend (UTC)**, such as:

```text
$13.06 today · $80.76 this week · $272.06 this month
```

These amounts are USD estimates from the gateway's meter. For billing, his company reconciles against its provider's usage reporting.